An extraction pipeline on Claude Fable 5.2 requests structured outputs every 25 minutes or so with a shared prefix. Refreshing the cache with a `max_tokens: 0` keep-alive is unavailable, since a request using `output_config.format` cannot take that form, and neither can one inside a Message Batches request. The same limit holds on Claude Fable 5.1, Claude Mythos 5.2 and Claude Mythos 5.1. For gaps of 5 to 60 minutes, such workloads rely on the 1-hour prompt cache TTL (time-to-live).